Someone who should manage company-wide Claude settings without deciding who else holds a parent role fits the parent organization admin role, which covers all parent-level work apart from choosing owners and admins. A person who must also make those choices needs to be a parent organization owner, and a parent organization must have one or more of them. These roles come with Claude centralized management, a beta on Enterprise plans. They are granted on the console's Admin roles page and are independent of permissions in child organizations.